An IT administrator rolling out Claude Code to several hundred engineers needs one restriction to hold for everyone. She knows that anything kept in a developer's own configuration can be changed by that developer.

Managed settings answer this. In Claude Code, managed settings are deployed by administrators and cannot be overridden by a user's local config. Anthropic's June 18, 2026 article "Steering Claude Code" described them as the only way to enforce a deterministic, organization-wide guardrail. It named hooks and permissions as the methods that enforce a deterministic guardrail and said managed settings go further. Hooks, which fire on lifecycle events such as tool calls, can be registered in managed policy settings. The administrator can therefore deploy her blocking hook there, where individual engineers' local config cannot override it.